"What are you still wondering about?" is the single reflective question at the end of the below, at and above worksheets in a differentiated science lesson. Since any task printed for students but missing from the teacher's plan is treated as a failure, the question is listed in the Worksheet tasks line for every tier. The science reference of Anthropic's `k12-lesson-differentiation` skill has Claude store it as `shared.reflect_prompt`.